The `system` field of a Claude Managed Agents (beta) agent holds the system prompt, which defines the agent's behavior and persona. It is distinct from user messages, whose job is to describe the work to be done. A coding agent created with the Python SDK could set it this way:

```python
system="You are a helpful coding agent."
```